**When anonymous joins end for Zoom Meeting SDK apps**

March 2, 2026 is the date after which a Zoom Meeting SDK app can no longer join a meeting anonymously and has to supply a valid OBF or ZAK token instead. An earlier date, February 7, 2026, applies to OBF tokens alone: from that day they have to be well-formed and unexpired to count as valid. Both dates appear under the heading "OBF/Anonymous Join Error Codes (2026 Enforcement)" in the partner-built Zoom plugin's Windows troubleshooting guide, which is kept in the anthropics/knowledge-work-plugins repository and targets SDK v6.7.2.26830.